IAuthServiceEvent is a Zoom Windows Meeting SDK interface declared in `SDK/x64/h/auth_service_interface.h`. According to the partner-built Zoom plugin's implementation guide, it requires 6 methods: `onAuthenticationReturn`, `onLoginReturnWithReason`, `onLogout`, `onZoomIdentityExpired`, `onZoomAuthIdentityExpired` and `onNotificationServiceStatus`. The first five are cross-platform. The sixth is Windows-only, and a Windows build must implement it.